Mixed-TTL prompt cache billing on the Claude API uses `A` (last hit), `B` (last 1-hour breakpoint after `A`) and `C` (last breakpoint). Three breakpoint sequences show it at work:

- 1h hit, three 1h misses, 5m miss: a cache read, then a 1-hour write, then a 5-minute write.
- Four 1h misses, 5m miss: `A` is 0, leaving only 1-hour and 5-minute writes.
- 1h miss, then a final 5m hit: `A`, `B` and `C` share one point, and the whole cached prefix is a cache read.